The `--auth` flag of the `ant` CLI is the recommended way to supply the `auth` object when creating a `wag` credential for workload authorization grants, a by-request Claude Managed Agents beta on the Claude API. Avoid standard input for this value, since some `ant` releases silently drop `scope` when it arrives that way. Replace the vault ID, MCP server URL and scopes below with your own.

```bash
ant beta:vaults:credentials create \
  --vault-id vlt_011CZkZDLs7fYzm1hXNPeRjv \
  --display-name Tickets \
  --auth '{type: wag, mcp_server_url: "https://mcp.example.com/mcp", scope: "tickets:read"}'
```